**One agreement for both the Claude API and HIPAA-ready Enterprise**

Covering Claude API usage and the HIPAA-ready Claude Enterprise plan in a single contract is possible when the agreement was signed after December 2, 2025. Organizations that signed for API usage earlier than that date have coverage for the API alone, and the Enterprise plan falls outside it. Extending coverage to the plan in that case means working with the Anthropic account team to sign a new Business Associate Agreement (BAA).